**Inline in the message or uploaded as a file?**

Data read from a Model Context Protocol (MCP) server in Python can reach the Claude API in either form. Uploading yields a result with the file's `id` and uses `await client.files.upload(file=mcp_resource_to_file(resource))`. Placing the data beside an instruction in a user turn takes a content block instead, shown here with an initialized session `mcp_client` and an `AsyncAnthropic` client:

```python
from anthropic.lib.tools.mcp import mcp_resource_to_content

resource = await mcp_client.read_resource(uri="file:///path/to/doc.txt")
response = await client.beta.messages.create(
    model="claude-opus-5-6",
    max_tokens=1024,
    messages=[{"role": "user", "content": [
        mcp_resource_to_content(resource),
        {"type": "text", "text": "Summarize this document"},
    ]}],
)
```

Both `mcp_resource_to_content` and `mcp_resource_to_file` are imported from `anthropic.lib.tools.mcp`.